**Which field on `workflow_run.status_idle` tells me whether the budget or my interrupt paused the run?**

None does. In Claude Managed Agents (beta), that event reports that a dynamic workflow run is idle without saying why, so the answer has to come from the session. Check the session's `stop_reason`: `budget_reached` indicates the budget paused the run.

The session may be reporting `requires_action` instead, because a call is waiting on your client. You then have two other checks. Look for a `session.thread_status_idle` event with `stop_reason` `budget_reached` from one of the session's threads, or compare the session's `usage.list_cost` with its budget. The cause matters for resuming: a budget pause needs the budget raised or removed, and an interrupt pause needs a `user.message`.